**Q: Singapore's privacy law is the one with the Do Not Call registry, and Canada's is the consent-based one. Do I have that right, going by Anthropic's compliance-check skill?**

You do. The compliance-check skill in Anthropic's legal plugin lists three differentiators for Singapore's PDPA: a Do Not Call registry, mandatory breach notification, and enforcement by the PDPC. Canada's law is PIPEDA, and the skill marks its jurisdiction as federal. It calls PIPEDA a consent-based framework under OPC oversight and notes that it is "being modernized."

Both laws sit in the skill's table of regulations to monitor beyond GDPR and CCPA/CPRA. Since the skill provides no legal advice and says that regulatory requirements change frequently, current rules should be confirmed with authoritative sources.